**`Agent` output with `status: "completed"` (Python Agent SDK)**

`"completed"` is the status of Claude Code's `Agent` tool output for a finished task. In the Python Agent SDK it includes `agentId`, `agentType`, `content` (text blocks with optional `citations`), `prompt`, `totalDurationMs`, `usage` and `totalToolUseCount`, which excludes SubagentHandback calls. `resolvedModel` names the model the subagent started on (Claude Code v2.1.174 or later), and `modelsUsed` lists models in order when one was swapped mid-run (v2.1.212 or later). `toolStats` holds counts such as `readCount`, `searchCount`, `bashCount`, `editFileCount`, `linesAdded` and `linesRemoved`. Note that `totalTokens` covers only the final API request, not the whole run.